# Questions and answers: MCP tool search compatibility in Claude Desktop on 3P

MCP tool search loads MCP tool schemas on demand. In Claude Desktop third-party (3P) deployments, it adds an `anthropic-beta` header value, deferred tool loading and `tool_reference` content blocks to requests.

**Which gateways pass those headers and blocks along?**
LiteLLM forwards `anthropic-beta` headers and `tool_reference` content blocks when it runs in passthrough mode. Cloudflare AI Gateway forwards them as well.

**What happens when an LLM gateway refuses the tool-search request shape?**
The status code decides. HTTP 400 or 422 makes the session repeat the request without tool search. With another status, such as HTTP 403, every message fails until the administrator sets `toolSearchEnabled` to `false` and users quit and reopen Claude Desktop.

**Our base URL is at Amazon's or Google's own host. How do we opt out?**
Set `toolSearchEnabled` to `false`. This applies to Amazon Bedrock and Amazon Bedrock Mantle at Amazon's host, and to Google Cloud's Agent Platform at Google's host. It disables tool search and Claude Code's experimental beta features. The provider's Auto mode review is the exception and isn't turned off.

**Which models get tool search on Google Cloud's Agent Platform?**
On deployments with no custom base URL, tool search applies to Claude 4.5 and later models.

**Does anything need enabling on Claude Platform on AWS?**
No. Tool search is on by default there, and the same is true of Claude Models on Google Cloud (Anthropic managed).